A moving company's quote assistant trims old tool results from each conversation. On Claude Opus 5.5 nobody saw an error; after an upgrade to Claude Fable 5.2, the same code began returning 400s.

The cause is the preserved-thinking check, which requires replayed `thinking` blocks to match the system prompt, tools and messages that produced them. It is enforced by default on the 5.6 models, Claude Fable 5.2, Claude Mythos 5.2 and, on the Claude API, Vertex and Foundry, Claude Mythos 5.1. There, a mismatching request gets a 400 even when it sends only the preserved-thinking header.

On other models, such as Claude Opus 5.5, a request that leaves the `drop_block`/`error` field unset can return with no dropped blocks and no 400. The earlier silence therefore did not show that the history was intact. The trimming is the edit to fix.